`Sentry-Bearer` is the only authorization scheme under which Sentry's hosted MCP server, `mcp.sentry.dev`, accepts organization-issued tokens:

```
Authorization: Sentry-Bearer <token>
```

These tokens are org auth tokens or internal integration tokens, and they aren't tied to a user's session. The scheme is a fixed property of the server, not something an organization configures, and the Anthropic vault can't send it. This limits both the Sentry autofix quickstart and the Sentry triage quickstart. The Sentry plugin in Claude Code is unaffected, because Claude Code holds that OAuth session itself.